**OpenSTAAD MCP Server: developer tier**

The OpenSTAAD MCP Server, the Claude marketplace plugin that connects Claude to Bentley STAAD.Pro, shows "Verified" in the developer tier field of its listing. The marketplace explains the label this way: "Verified plugins come from developers whose identity Anthropic has verified." For this plugin, the developer is Bentley Systems Inc., which the listing names as its maker.